Whether a deck is built on a firm's own template or on default layouts depends on what is mounted at `./templates/`. If a firm template is there, Claude is instructed to use it. If none is mounted, the default layouts apply. This choice is one of the conventions in `pptx-author`, a skill from Anthropic's financial-services repository that writes a `.pptx` file to disk when a managed-agent session runs without an open Office app.